# Troubleshooting: Claude Code can't find the official plugin marketplace

**Symptom.** In a Claude Code session you run `/plugin install <plugin>@claude-plugins-official` and get:

```text
Marketplace "claude-plugins-official" not found
```

The identical text can show up without any install attempt. The `/plugin` panel has an **Errors** tab that lists load failures, and the message appears there when a plugin listed in your settings names a marketplace you haven't added.

**Cause.** A marketplace is a catalog that Claude Code installs plugins from, and the official one isn't registered on this machine yet. Normally Claude Code registers it by itself the first time you start an interactive terminal session. If your only use of Claude Code so far has been through the VS Code extension, that step hasn't run. Claude Code also skips or defers the step in three cases:

* A policy blocks the source.
* `CLAUDE_CODE_DISABLE_OFFICIAL_MARKETPLACE_AUTOINSTALL` is set.
* An earlier attempt failed and is waiting to retry.

**Fix.** Add the marketplace yourself, then repeat the install:

```text
/plugin marketplace add anthropics/claude-plugins-official
/plugin install <plugin>@claude-plugins-official
```

Between the two commands, `/plugin marketplace list` should show the marketplace if the add worked.

**A common wrong turn.** Copying the name out of the error message and passing it to the add command fails, because `claude-plugins-official` alone is a bare name and not a valid source. The bare hostname `marketplace.anthropic.com` fails for the same reason. Use the GitHub shorthand `anthropics/claude-plugins-official`, or the clone URL `https://github.com/anthropics/claude-plugins-official.git`.